Oliver runs a plant nursery's online shop and wants weekly stock updates posted in Zoom chat: some text, a little formatting and a photo of the new arrivals. He wonders whether those needs alone force him toward one of Zoom's two chat APIs.

They mostly don't. In the feature comparison of the Zoom Plugin's API Selection Guide, both the Zoom Team Chat API (messages sent as a user) and the Zoom Chatbot API (messages sent as a bot) support plain text messages and markdown. Both also support images, with one difference: image support is basic in the Team Chat API and rich in the Chatbot API. Oliver can therefore decide on other grounds, such as whether the update should appear from him or from a bot, unless rich images matter to him.